**Q: I keep seeing Advantage Solutions mentioned as a Claude customer. What does that company actually do?**

Advantage Solutions is a large provider of retail solutions for consumer packaged goods (CPG) brands and retailers across North America. It sits between 4,000 CPG manufacturers and the retailers where those manufacturers' products are sold. Much of its work happens inside stores: its 60,000 frontline teammates demo products and restock shelves overnight, across more than 90% of US zip codes. Anthropic's case study on the company illustrates this with the grocery store free sample, noting that an Advantage Solutions teammate probably handed it to you. The case study lists the company's industry as retail services.